**Checking a server until the data is ready**

Marcus maintains a browser client for a museum's remote tours, built on the Zoom Video SDK for Web. Custom messages from the tour leader's Windows app do not always arrive, so he wants the browser to ask his server repeatedly and stop once there is an answer.

The Zoom plugin's Video SDK Web command channel guide shows this as a server-side polling fallback for cross-SDK messages on the command channel, the SDK's custom messaging within a session:

```javascript
const pollTimer = setInterval(async () => {
    const res = await fetch(`/api/status/${sessionName}`);
    const data = await res.json();
    if (data.ready) {
        clearInterval(pollTimer);
        handleData(data);
    }
}, 3000);
```

`setInterval` runs the function every 3000 ms. Each run fetches the sample status endpoint `/api/status/${sessionName}` and parses the response as JSON. When `data.ready` is set, `clearInterval(pollTimer)` ends the polling and `handleData(data)` receives the data. Until then, the timer keeps running.